# The anatomy of a streamed Claude message

A streamed response from the beta Claude Messages API (`POST /v1/messages`) arrives as a series of events, and each event's `type` takes one of six values. Three concern the message as a whole: `message_start`, `message_delta` and `message_stop`. The other three concern a single content block, meaning one typed piece of the response: `content_block_start`, `content_block_delta` and `content_block_stop`. Every block-level event carries a numeric `index`.

## What a block can be

The `content_block` field of a `content_block_start` event holds one of 18 kinds of block. They can be grouped for study:

- **Text and reasoning:** text, thinking, redacted thinking.
- **Tool calls:** tool use, server tool use, MCP tool use.
- **Tool results:** web search, web fetch, advisor, code execution, bash code execution, text editor code execution, tool search, MCP tool result.
- **Others:** container upload, compaction, fallback, MCP tool listing.

## How a block grows

A `content_block_delta` event carries a `delta` object in one of six forms:

| Delta | Fields |
|---|---|
| `text_delta` | `text` |
| `input_json_delta` | `partial_json` |
| `citations_delta` | `citation` |
| `thinking_delta` | `thinking`, `estimated_tokens` |
| signature delta (`BetaSignatureDelta`) | not covered here |
| `compaction_delta` | `content`, `encrypted_content` (each a string or null) |

Reasoning text shows how increments work. The `thinking` string in one `thinking_delta` is only the newest fragment for that block. A client obtains the block's full `thinking` value by joining the fragments of successive `thinking_delta` events.